Rafael has his framework, rating definitions, review template and manager instructions in one folder, and Claude has access to it in the Claude desktop app. He typed "help with reviews," deleted it, and is unsure what to ask for so that forty store managers end up following the same steps.

The recommended prompt in Claude Cowork asks for a skill, a reusable process that managers run by name. With his working folder selected in Cowork's chat bar, he pastes:

```
Help me build a /manager-review skill for our managers. The skill should walk a manager through gathering input, scoring against our competencies, and drafting the review in our template. It should quote our rating definitions verbatim and never invent criteria that aren't in the framework.
```

The prompt requests a reusable output, lists the steps in order and says what must not be made up. It works without the Human Resources plugin.